A customer support team's agents keep notes in memory store files as they work through tickets. The administrator drafting an upgrade plan for self-hosted Claude Managed Agents intends to shut the server down first and clean up the sandboxes afterward.

That order risks data. Sandboxes must be stopped while the server is still running, or they lose any memory store files that they haven't saved.

Stopping running work is also the point where the maintenance window starts. The administrator rewrites the plan so that clients stop sending messages, running sessions finish, and the sandboxes stop while the server is up.

The last step differs by platform. On Kubernetes, the servers are stopped after the dispatcher (which manages sandboxes) and the sandbox pods. On Docker Compose, the rest of the stack stays running after the sandboxes stop, because the backup needs its database.